A research team works with very long reports, and their administrator keeps telling each newcomer to open the model picker in Claude Desktop and switch to the larger context option. She would like new people to begin there automatically in the team's third-party (3P) deployment.

Claude Desktop v1.28929.0 (2026-08-11) added `modelPrefer1mContext` for this purpose. It defaults to `false`. With the value `true`, a user who hasn't chosen a model yet starts on the 1M-context variant of the default model. The condition is that the deployment marks or reports that model as 1M-capable, and auto-discovered models count too.

The setting never changes a saved selection. Colleagues who already picked a model stay on their choice, so the administrator still has to ask them to switch by hand if she wants everyone on the 1M-context variant.